A finance lecturer is preparing worked examples for a course unit that moves from loan losses to portfolio risk, capital and derivatives. She would like one toolset usable from Claude that touches each stage, so she checks what the `pyvar-credit-risk` skill, part of the Pyvar Credit Risk plugin, can calculate.

The functions match her outline. For loan losses there are expected loss and PD/LGD/EAD (probability of default, loss given default, exposure at default). Portfolio risk is served by credit VaR (value at risk) in both Vasicek and Monte Carlo forms. Capital comes as IRB (internal ratings-based) and standardised. For derivatives, the skill has SA-CCR (the standardised approach for counterparty credit risk), the XVA adjustments CVA, DVA and FVA (credit, debit and funding valuation adjustments), and CDS (credit default swap) pricing. These are among 55 functions that the skill runs on the live pyvar.com API.